An engineer embedding the sandbox in a long-running desktop app wants to know whether the network block is really tested before commands run, and whether that test repeats for each session.

In Anthropic Sandbox Runtime (srt) on Windows (alpha), `initialize()` verifies the egress fence, the set of filters that blocks the sandbox account's direct outbound connections. It runs a probe under the write-restricted token, the same token that sandboxed commands get, and it fails if the probe is not blocked.

A passed check is remembered for the rest of the process, so her app's later sessions reuse the result. Two events end that: the sandbox account changes, as in a re-install, or a session asks for the other loopback mode through `network.allowLocalBinding`.